**Content Security Policy for the Zoom Meeting SDK for Web**

A Content Security Policy (CSP) header must be configured to allow the Zoom Meeting SDK for Web if a site uses such headers. The browser support reference in the Zoom plugin, a partner-built Claude plugin in anthropics/knowledge-work-plugins, gives the policy below. It permits `blob:` workers, scripts from Zoom domains and one CloudFront host, and HTTPS and WebSocket connections to Zoom domains.

```
Content-Security-Policy: 
  default-src 'self';
  base-uri 'self';
  worker-src blob:;
  style-src 'self' 'unsafe-inline';
  script-src 'self' 'unsafe-inline' 'unsafe-eval' https://zoom.us *.zoom.us dmogdx0jrul3u.cloudfront.net blob:;
  connect-src 'self' https://zoom.us https://*.zoom.us wss://*.zoom.us;
  img-src 'self' https:;
  media-src 'self' https:;
  font-src 'self' https:;
```